To teach Claude the shop's tone, a plumbing-supply store's help widget builds a prompt with a line of instructions, a sample question and answer, and finally the customer's real question:

```python
f"Answer briefly.{HUMAN_PROMPT} Do you cut pipe?{AI_PROMPT} Yes, in store.{HUMAN_PROMPT} {question}{AI_PROMPT}"
```

This is a Text Completions prompt, and the `anthropic` Python SDK 1.x has dropped both that interface and its constants. The Messages API carries the same structure as separate fields. Instruction text that came before the first `HUMAN_PROMPT` is passed as `system=`. Every `HUMAN_PROMPT` turn turns into a `user` message and every `AI_PROMPT` turn into an `assistant` message, alternating in the original order:

```python
message = client.messages.create(
    model="claude-opus-5-6",
    max_tokens=256,
    system="Answer briefly.",
    messages=[
        {"role": "user", "content": "Do you cut pipe?"},
        {"role": "assistant", "content": "Yes, in store."},
        {"role": "user", "content": question},
    ],
)
```